An engineer at a travel booking site is upgrading self-hosted Claude Managed Agents from 0.17.0, and the database migration fails. All traffic, the migration included, goes through a connection pooler in transaction mode.

On upgrades from 0.17.0 or earlier, two database setups make the migration or the server fail. The first is hers: a migration that runs through a pooler in transaction mode. The fix is a direct connection for the migration, set in `migrate.database.url` in the server values file on Kubernetes, or in `store.migrate_database_url` on Docker Compose.

The second is connection strings that lead to different databases. If `store.control_database_url` or `store.listen_database_url` is set, it has to reach the same database as `store.database_url`. She gives the migration its direct connection, then compares those settings before trying again.